**Sign-off gates in the Claude Code Migration Kit**

A sign-off gate in Anthropic's Claude Code Migration Kit is a point where a prompt says "stop and show me" or "no fan-out until I sign off." According to the kit's CLAUDE.md, such a gate ends the workflow: the phase is over, and Claude returns the evidence and exits. It does not proceed on inferred approval. The human re-invokes the next phase. Resuming is free because the kit keeps its work queues on disk, where a unit counts as done when its output file exists.